The ncr-writeup skill in Anthropic's Claude for Manufacturing plugin instructs Claude, when a requirement cannot be located, to state what it searched so the next person avoids repeating the search. Its illustrative example concerns surface finish on a feature. The write-up lists the 4471-B drawing package (Rev B and Rev C), the internal spec QS-114, and the Example Aerospace flow-down on PO-4471. It concludes that the finish is either uncontrolled there or specified somewhere not visible, and ends: "This NCR is blocked until someone confirms which." NCR stands for nonconformance report.